A retailer wants Claude to tag 450,000 product reviews and needs to know how to split the work and whether it can all be queued together. The Message Batches API has its own rate limits by usage tier, shared across all models. A batch request is one part of a Message Batch, and RPM means requests per minute.

| Tier | RPM | Batch requests in processing queue | Batch requests per batch |
| --- | --- | --- | --- |
| Start | 1,000 | 200,000 | 100,000 |
| Build | 2,000 | 300,000 | 100,000 |
| Scale | 4,000 | 500,000 | 100,000 |

With one review per request, the job needs at least five batches on any of these tiers, since a batch holds at most 100,000. Only the Scale tier can hold all 450,000 in the queue at once. On Start or Build, the retailer submits in waves as earlier requests are successfully processed.